Rosa leads engineering at an online furniture shop, and her support agent gets more expensive with every ticket it handles in a run, because each call resends all earlier lookups. She wants numbers before approving a fix.

SDK-based automatic context compaction in the Anthropic Python SDK (0.74.1 or later) addresses this. It replaces a long conversation history with a short summary once a token threshold is passed. A Claude Cookbook tutorial published November 24, 2025 measured it on a customer service agent processing 5 support tickets. Without compaction, the run used 208,838 total tokens, 204,416 of them input. With 2 compactions, it used 86,446 total tokens, 82,171 of them input. The saving was 122,392 tokens, or 58.6%.

Rosa's team enables it through the `compaction_control` parameter of `tool_runner`. On Opus 4.6, server-side compaction is recommended instead.